A selfie and a government ID come from the person who applies, and they are required only if that person's identity isn't yet verified in the Verification Portal. Most of the remaining answers sit with Legal, Finance, cloud admins, Product and Security, which is why asking them early helps. From Security you need someone who can be reached 24/7; Claude Platform additionally requires this person to be on the company's email domain. These inputs go into Anthropic's application for Enterprise Frontier Safeguards, a program in beta.